Hosts return to `CMA_MCP__ALLOWED_HOSTNAMES`, the `mcp` lists and any other setting they were taken from at the very end of a self-hosted Claude Managed Agents rollback to a release with workload authorization grants (beta). These are the hosts of `wag` vault credentials and of authorization servers. By then, `agent_identity.wag` must be set and missing or changed credentials replaced. If a restore took place, deletions made after the backup and earlier access stops must have been repeated as well.